**How do I keep the Claude for Office add-in off every document labeled Highly Confidential?**

Add a statement to `access_policies`, the add-in's list of allow/deny rules, that denies `addin.access` on open files carrying that Microsoft Purview sensitivity label. `addin.access` controls whether the add-in runs at all on the open document.

```json
{
  "effect": "deny",
  "action": "addin.access",
  "resource": {
    "type": "open_file",
    "identifiers": [{ "type": "mip_label_guid", "equals": "<guid>" }],
    "description": "Highly Confidential"
  }
}
```

Put the label's GUID in place of `<guid>`. The `description` is optional. The access-policies command in Anthropic's claude-for-msft-365-install plugin calls this shape the common ask.